Diego opened his Claude account years ago with a university email address, and he has now created a second personal account under a new address. He ran a data export on the old one, downloaded the files, and is searching the new account's settings for somewhere to upload them. There is no such place. Exported Claude data can't be imported into another personal Claude account, and Anthropic does not support migrating data between personal accounts.

The export remains useful as his own copy of the old conversation data and account user data. A different route exists only for joining a Claude Team or Enterprise organization, where much of a person's work, though not everything, can move into the organization's workspace if both use the same email address.